**How to check a user's Workspace role with curl and the Claude API**

To find out what role a user has in a Workspace, call Get Workspace Member, a beta organization endpoint of the Claude API, and read one field of the response.

1. Set three shell variables. `WORKSPACE_ID` holds the ID of the Workspace, `USER_ID` holds the ID of the User, and `ANTHROPIC_API_KEY` holds your API key.

2. Send the request:

```bash
curl https://api.anthropic.com/v1/organizations/workspaces/$WORKSPACE_ID/members/$USER_ID \
    -H 'anthropic-version: 2026-10-21' \
    -H "Authorization: Bearer $ANTHROPIC_API_KEY"
```

3. Look for `workspace_role` in the JSON that comes back. In Anthropic's example response the value is `"workspace_admin"`.

The command carries two headers. `Authorization: Bearer $ANTHROPIC_API_KEY` authenticates the call by passing the API key as a bearer token, which means the word `Bearer`, a space and then the key. That header sits in double quotes so that the shell replaces the variable with the key before sending it.

The other header, `anthropic-version`, is an optional string for Get Workspace Member. The reference example includes it and sets it to `2026-10-21`. Single quotes are fine there because the value contains no shell variable.

The command has no method flag because curl sends `GET` by default, and `GET` is the method that Get Workspace Member uses on `/v1/organizations/workspaces/{workspace_id}/members/{user_id}`. Everything that selects the member is in the URL path.